Before approving next quarter's budget, a finance analyst named Tomás needs to see what moving goods will cost. He wants to ask for new prices and go back over the offers his company already requested.

The Flexport plugin in the Claude marketplace lists six quote and pricing tools. Three have quotes in their names:

```
rates_browse_quote_requests
rates_get_quote_details
rates_get_quote_request_details
```

The other three name rates and instant prices:

```
rates_request_rate
rates_search_instant_price
rates_evaluate_total_price_from_instant_price_search
```

Together they line up with two tasks in Flexport's marketplace description, which says the plugin helps users review quote requests and pricing and request rates. All six names start with `rates_`, a prefix that the plugin's two booking tools also use. Tomás can find the plugin at claude.com/marketplace/plugins/flexport.